Two colleagues at a publishing house are trying to send Claude activity to their security tool. One, an Admin, can't find the settings page at all. The other, an Owner, opens the page but sees no switch. They suspect something is broken in their Claude Enterprise organization.

What they see matches their roles. In a Claude Enterprise organization, only the Primary Owner can turn the Claude Compliance API on or off, from Organization settings > API. Owners see that page but not the Compliance API toggle, and Admins don't see the page at all.

They need to ask the Primary Owner to enable the Compliance API. If their organization is linked to a parent organization, the parent organization's Primary Owner enables it. The Owner can then create an access key on the same page, limited to their own organization.